A marketing coordinator has a sticky note on his monitor listing which Claude model to use for taglines, which for reports, and which for planning. He often forgets to check it before he starts typing.

If his Enterprise organization has turned on the model router, a beta feature of the unified Claude experience, he can drop the note. The router appears in the model picker as an option called "auto" (Auto). When he starts a new chat on Auto, Claude reads his first message and picks both the model and the effort level for that conversation. It chooses among Haiku 5.5, Sonnet 5.5, and Opus 5.5. Neither he nor his admin can edit that list, because the set is not configurable, and it may change over time. The router isn't available to every Enterprise organization.